**Background tasks that stop with no confirmation**

Background tasks in an idle cloud session can be stopped by a single action that usually shows no confirmation first. Claude Code on the web dropped that confirmation, in most cases, as part of the Claude Code 2.1.340 release (December 8, 2026). The action to be careful with while such tasks are still running is archiving the session.